Montgomery County Food Bank gave paid Claude seats to about 14 staff, according to its Claude customer case study. Jay Martin, the Marketing and Communications Manager, reserved them for people who would use tools such as Claude Cowork in depth, and he showed each team how to build a Claude project holding its own documents. Martin himself used Claude in Chrome daily for form building and website editing. The Programs, Sourcing and Operations teams used Claude in the food bank's Microsoft apps to build slide decks, dashboards and one-pagers.